Six routes, one host, and two writable directories describe the reach of an agent's tools in one of Anthropic's self-hosted sandbox demos. The host is `api.anthropic.com`, and the six routes divide into four on the sandbox's own session and two on work items (queue entries) in its own environment. The directories are `/workspace` and `/tmp`. These limits apply to each NVIDIA OpenShell sandbox in the Claude Managed Agents OpenShell demo of anthropics/claude-quickstarts.